Having just installed the Common Room plugin for Claude, a new account executive wonders what she should type to get a batch of prospects acted on. The plugin's contact-actions skill lists the requests that trigger it, and they read like ordinary seller speech. For enrollment there are "put everyone who [signal] into [sequence]" and "enroll [contacts] in [sequence]". For phone work there are "push [segment] to the call list" and "run a call blitz on [signal]". For CRM work there is "export [contacts] to Salesforce". Two more cover follow-up on earlier runs: "did that go through" and "why did [contact] fail". The bracketed words are placeholders that she fills with her own signal, segment, sequence or contact name. A signal here means something a contact did or showed, such as visiting the pricing page.